**Q: I assumed Anthropic hosts the machine that Claude controls and keeps the screenshots. Is that how computer use works?**

That assumption is backwards. The computer use tool on Claude Platform is client-side, meaning Claude only asks for actions such as a click or a screenshot, and your application runs every one of those calls in an environment under your control. Screenshots and files are captured and stored there, in your environment, and not by Anthropic. The feature is eligible for zero data retention (ZDR), with one qualification: restrictions apply to Covered Models, so check whether the model you plan to use falls into that group before relying on ZDR eligibility.